**Q: What escape hatches does the Anthropic PHP SDK have for parts of the Claude API that aren't documented, and how do I pick?**

There are two, and the choice depends on what is undocumented.

For an undocumented *parameter*, keep calling the normal method and add values through `RequestOptions::with()`. The options `extraQueryParams`, `extraBodyParams` and `extraHeaders` work on any endpoint:

```php
use Anthropic\RequestOptions;

$message = $client->messages->create(
    maxTokens: 1024,
    messages: [['role' => 'user', 'content' => 'Hello, Claude']],
    model: 'claude-opus-5-6',
    requestOptions: RequestOptions::with(
        extraBodyParams: ['my_body_parameter' => 'value'],
    ),
);
```

For an undocumented *endpoint*, use `$client->request(...)`, which takes `method`, `path`, `query`, `headers` and `body`. Requests sent that way keep the client's authentication, retries and other features.